A beekeeping logbook has an agent that calls tools to fetch hive weights. To save each reply, its developer wrote a helper that pulls out the readable words, discards the other blocks and sends that string back as history.

The Claude Messages API expects the reply to return intact. Taking another turn means adding two entries to `messages`: first an `assistant` message holding the previous response's `content` array, unchanged, and then the next `user` message. For a reply with one text block, the additions are:

```json
[
  {"role": "assistant", "content": [{"type": "text", "text": "Hive 3 gained weight."}]},
  {"role": "user", "content": "And hive 4?"}
]
```

During tool use, the array can also hold `thinking` and `tool_use` blocks, which must go back exactly as they came. The helper can extract words for display, while the stored history keeps the whole array.